An Enterprise Owner wants the team's analyses to run on the group's own powerful servers, so he turns off **Cloud** in **Organization settings > Claude Science**. He then notices Claude still running commands in the cloud and goes looking for another switch.

Turning **Cloud** off has a narrower effect than he assumed. It makes Claude Science's tools run code only in the other places he allows. Claude's ability to run commands in the cloud is governed separately, by **Cloud code execution and file creation** in **Organization settings > Capabilities**.

He should leave that second setting on, because Claude Science can't run analyses or skills in chats without it. If he later wants **Cloud** back, it has a dependency of its own: **Chat and Cowork unified** must be on. These controls apply to Team and Enterprise plans.